# Version checklist for four Claude Code fixes in VS Code

Several fixes for the Claude Code VS Code extension depend on the installed version. The extension is updated in VS Code's Extensions view.

**Extension 2.1.301 or later: equations.** When a response shows LaTeX code such as `\frac{a}{b}` where an equation should be, confirm this version first. Then ask Claude to send the formula again by itself as a `$$` block.

**Extension 2.1.307 or later: trusting a TLS-inspecting proxy.** Get the proxy's root CA certificate from your IT team in PEM format, and give its full path, with no `~`, to `NODE_EXTRA_CA_CERTS` in the `env` block of `~/.claude/settings.json`. On Windows every backslash is written twice:

```json
{
  "env": {
    "NODE_EXTRA_CA_CERTS": "C:\\certs\\example-ca.pem"
  }
}
```

For a window connected to WSL, an SSH host or a dev container, place the file and the setting on that system.

**Extension 2.1.309 or later: freeing `Ctrl+J`.** To stop the key from adding a line in the prompt box, unbind it in `~/.claude/keybindings.json` (or in the `CLAUDE_CONFIG_DIR` directory if that variable is set) and run **Developer: Reload Window**. This is a whole file:

```json
{ "bindings": [ { "context": "Chat", "bindings": { "ctrl+j": null } } ] }
```

In an existing file, the `"ctrl+j": null` line joins the `bindings` object of the `Chat` entry, which you add if it is absent.

**Before v2.1.318: an extra reinstall trigger.** Starting `claude` in VS Code's integrated terminal reinstalled an uninstalled extension. Running `/ide` from an external terminal while VS Code is running still makes the Claude Code CLI reinstall it. Setting `autoInstallIdeExtension` to `false` in `~/.claude.json` and uninstalling again stops that.